**Two questions that decide how much Slack automation an organization gets**

First, is the organization a Claude Enterprise organization? If not, it has no access to the API that manages Claude's settings in Slack channels and workspaces. Second, does it have a restricted compliance configuration, such as zero data retention? If so, the only HTTP methods it can send are `GET` and `DELETE`. These two answers set an organization's access to the Claude Tag API, which is in beta and manages Claude Tag, the feature in which Claude replies in a Slack thread after someone mentions it.